Narrowing a TRES Finance rollup rule to one type of sub-transaction is done with a `FinancialAction` enum value; examples are `REWARD`, `NATIVE_TRANSFER` and `TOKEN_TRANSFER`. Gas and fee rollups are the case where this filter stays null, since `fees: ONLY` does that job. The field that accepts the enum value or null is `subtxType`, described in the tres-rollup-rules skill that ships with the TRES Finance plugin for Claude Code and proposes rules for aggregating repetitive sub-transactions.